**I assumed Legora only uses Claude for a chat assistant on the side. Is that right?**

No, the use is broader than that. Legora, the European legal technology company, uses Claude throughout its platform. According to Anthropic's customer story, Claude powers three kinds of functionality there: assistant tools, document review and intelligent workflows. The story also says Legora offers flexible agentic workflows across its entire legal platform, so they are not confined to a single feature. The assistant is one of several places where Claude appears in the software Legora builds for law firms and in-house legal teams.